**Q: Our Claude eval is tiny and cheap to run. Is walking a staircase through model and effort combinations still worth it?**

On a cheap eval the dollar savings are small. One measured program's full grid of Claude model tiers and effort levels cost about $20 all-in, so skipping cells would not have saved much. What the staircase walk buys in that situation is mostly discipline that you can pre-register. The walk starts at the top tier's low-effort cell and follows the boundary of a quality floor fixed in advance, so the procedure can be written down before any results arrive. For a cheap eval, that is the main reason to choose it.